**Checking my understanding before a design review: for a Zoom integration, the credentials stay on my backend and the client only ever receives short-lived tokens. Does that match the guidance in the Zoom plugin for Claude?**

Yes, that matches. The preflight runbook for the plugin's `general` skill, found at `partner-built/zoom-plugin/skills/general/RUNBOOK.md` in Anthropic's knowledge-work-plugins repository, puts it in one line under "Confirm Required Credentials": "Keep credential storage server-side; only expose short-lived tokens to clients." The rule has two halves. Stored credentials belong on the server, and whatever is handed to a client should be limited to tokens with a short lifetime.